Zero is a possible result even when a credit token is redeemed on the retry of a refused Claude request. One case is a fallback model that already has the prompt in its cache. At the other end, the ceiling is the number of tokens the refused request read from cache, and the measurement uses the fallback model's count of the prompt. These limits define the amount of fallback credit, a beta on Claude Platform (header `fallback-credit-2026-07-01`).